**Migration note: from a chat prompt to an outcome (Claude Managed Agents beta, Python SDK)**

Our quarterly churn job used to open a Claude Managed Agents session and ask for a report in a `user.message`. The job exists to produce one deliverable, and a session of that kind (an artifact, a report, a PR, a dataset) should start with `user.define_outcome`. An outcome states what "done" looks like, and the harness then runs an iterate -> grade -> revise loop. The loop ends when the artifact meets the rubric, when it hits `max_iterations`, or when it is interrupted.

Session creation is unchanged, and only the first event differs:

```python
session = client.beta.sessions.create(
    agent=AGENT_ID,
    environment_id=ENVIRONMENT_ID,
    async_tools={"type": "enabled"},
    title="Quarterly churn report",
)

client.beta.sessions.events.send(
    session_id=session.id,
    events=[
        {
            "type": "user.define_outcome",
            "description": "Write a quarterly churn report in Markdown",
            "rubric": {"type": "text", "content": RUBRIC_MD},
            "max_iterations": 5,
        }
    ],
)
```

The old prompt was split in two. Its request became `description`, the string naming the task that the agent works toward. Its expectations about format and content became the criteria in `RUBRIC_MD`, a Markdown string. The `user.message` was deleted, since `description` already carries the task and a separate message is normally not needed.

Our interactive assistant, which discusses churn numbers with account managers, was left on `user.message` because it is a conversational session.